One part of the PandaDoc plugin for Claude is tied to a moment in time: it runs when a session starts. The plugin, which creates proposals, quotes, contracts and NDAs (non-disclosure agreements) and sends them for e-signature, includes this component in addition to its seven listed skills. The Claude marketplace listing identifies the component by the name SessionStart.